**Verification or introspection of access tokens**

Verification and introspection are the two ways an MCP server may examine the access token on a request from a self-hosted Claude Managed Agents deployment, which obtains such tokens with workload authorization grants. Either way, the examination happens before the server acts on the request and covers four things: issuer, expiry, scope, and audience. The server's owner must also keep tokens out of tool results and tool descriptions.